# Questions and answers: the deprecated `claude-code-plugins` marketplace in Claude Code

**A tutorial tells me to run `/plugin marketplace add anthropics/claude-code`. Should I?**
No. That command adds `claude-code-plugins`, the plugin marketplace (a catalog of plugins) in the `anthropics/claude-code` repository, and it is deprecated. Skip the step and get the plugin from Anthropic's official marketplace in your shell:

```
claude plugin install <plugin>@claude-plugins-official
```

**I already installed plugins from `claude-code-plugins`. Do I need to reinstall them?**
In most cases you don't. Both the installed plugins and the marketplace can stay as they are, since they receive updates from the `claude-plugins-official` repository. Two plugins are exceptions: `ralph-wiggum` and `claude-opus-4-5-migration`.

**What happened to `ralph-wiggum`?**
It was renamed `ralph-loop`, and its commands now begin with `/ralph-loop:`. Check whether those commands are available. If they aren't, install the plugin from your shell:

```
claude plugin install ralph-loop@claude-plugins-official
```

**And `claude-opus-4-5-migration`?**
That plugin is retired and should be removed. The uninstall command, run in the shell, names the old marketplace after the `@`:

```
claude plugin uninstall claude-opus-4-5-migration@claude-code-plugins
```

**Which marketplace name goes in which command?**
Installs use `claude-plugins-official`, whether the plugin is `ralph-loop` or another one that a tutorial mentions. The removal of `claude-opus-4-5-migration` uses `claude-code-plugins`.